The owner of a comic-book shop wrote a Ruby bot whose tool fetches long story-arc summaries. He wants to adjust those summaries before Claude reads them and has spent an evening hunting for a callback that hands them over.

The Ruby SDK's tool runner (beta), which runs tools and keeps the conversation state, has no hook that returns tool results. It leaves a window instead. When `runner.next_message` returns, the runner has already run that turn's tools and appended their results as the last entry of `runner.params[:messages]`. Edit them in place there, before the next request sends them to Claude:

```ruby
loop do
  message = runner.next_message
  break unless message

  last = runner.params[:messages].last
  if last && last[:role] == :user && last[:content].is_a?(Array)
    last[:content].each do |block|
      block[:cache_control] = {type: "ephemeral"} if block[:type] == :tool_result
    end
  end

  break if message.stop_reason != :tool_use
end
```

This version adds `cache_control`, which enables prompt caching on the summaries. The same spot suits transforming the output.